PR Review Toolkit, Anthropic's plugin of six pull request review agents, lets a user request several agents at once in either of two ways. Running them in parallel is faster:

```
"Run pr-test-analyzer and comment-analyzer in parallel"
```

Running them sequentially suits cases where one review informs the other:

```
"First review test coverage, then check code quality"
```

Both example requests come from the README of `pr-review-toolkit` in the `claude-plugins-official` repository.